Every time his genealogy assistant fetches another census record through a tool, a developer appends a hand-computed note to the result saying how much space is left. The assistant runs on Claude Haiku 4.5, where the Claude API already supplies that information through context awareness, the model's tracking of its remaining context window. Following each tool call, the API injects a capacity update of this form:

```xml
<system_warning>Token usage: 35000/200000; 165000 remaining</system_warning>
```

With it, Claude Haiku 4.5 can plan a long search against the space that is actually left and need not guess. The developer can drop his note, and he does not send the tag: the API adds it automatically. Only Claude Haiku 4.5 and Claude Sonnet 4.5 get these updates, and Claude Sonnet 4.5 is retired on Anthropic-operated platforms. Partner-operated platforms follow their own retirement schedules.